`SplitScore.significant`, in the hillclimb state schema (v2) of the Claude API skill's eval tooling, is a boolean whose point of comparison is the baseline, the variant listed first in `variants`. A false value changes how `report.html` presents the number: the score is greyed out and badged "within noise". The field is optional.

```json
{ "score": 0.62, "significant": false }
```